A researcher's literature-review requests occasionally run a very long time, and he would rather have the server give up after roughly twenty minutes than keep going for an hour.

The Claude API's beta `server_timeout_minutes` parameter sets how many minutes the server works on a request. It takes an integer from 15 to 60, and the default is 60. The value is an upper bound and is not precise.

```json
{"server_timeout_minutes": 20, "resumption": {"type": "enabled"}}
```

Normally, a request still running at the timeout ends in a `timeout_error`. With the beta `resumption` parameter enabled, as above, it ends with `stop_reason: "server_timeout"` instead, unless it has no new output or the server cannot stop it cleanly. A client that enables `resumption` can set its own timeout to the same value. The parameter also appears in a Message Batch request's `params`.